The Claude API restrictions on limited sandboxes belong to Claude Managed Agents, which is in beta under the header `managed-agents-2026-04-01`. They cause the Claude API to reject some of the calls that originate in a cloud sandbox configured with `limited` networking. Only certain calls are rejected. A developer who depends on a rejected call keeps it working by moving the call out of the sandbox.